**Troubleshooting: Communication Mix-Ups in the MCP Community**

These entries follow SEP-994, created on 2025-07-17, the process document that defines how Model Context Protocol (MCP) contributors communicate.

**Symptom: You posted a general MCP support question on the project's Discord server, and it seems out of place.**
The server is meant for people who contribute to MCP. General MCP support is outside its purpose.

**Symptom: You want to start contributing and cannot tell whether Discord is appropriate.**
It is. Public channels are the default, and community onboarding and contribution guidance are among their uses. They also cover office hours and maintainer availability, Working and Interest Group discussions, SDK and tooling development, and open engagement and collaborative development.

**Symptom: A chat has grown into a long debate or has uncovered a bug.**
Discord serves real-time or ad-hoc discussion among contributors. The other two primary channels fit these cases: GitHub Discussions takes structured, longer-form discussion, and GitHub Issues takes actionable tasks, bug reports and feature requests.

**Symptom: The problem you found is security-sensitive.**
Such issues have their own process, defined in SECURITY.md, separate from ordinary use of the three primary channels.

**Symptom: You are citing SEP-994 as the current word on MCP requirements.**
Its status is Final, and it is preserved as a historical record of the design as accepted, so it does not reflect protocol changes made after finalization. The current MCP specification and its changelog hold the authoritative requirements.